One API call to Claude is the whole cost of reviewing a submission in the pipeline of "Content policy enforcement with Claude", the content moderation cookbook in Anthropic's claude-cookbooks repository. That single request covers the submission's text and its image together and converts them into typed fields, on which the policy rules then operate. The component responsible for making the call is named the extractor.